Sorting Model Context Protocol (MCP) SDKs into three support tiers, each with objective and measurable criteria, sets clear expectations about which features an SDK supports, how it is maintained and what quality it meets. Inna Harper and Felix Weinberger proposed this classification in a Standards Track document created on 2025-10-29: SEP-1730, "SDKs Tiering System". Because its status is Final, the text records only the accepted design. Anyone checking for later changes should consult the current MCP specification and its changelog, which are authoritative.